`betaFeaturesEnabled` was a Claude Desktop managed configuration key described as "Allow beta features". Its history is unusually short: Claude Desktop v1.14271.0, released on 2026-06-18, both added the key and deprecated it. No release therefore shipped it without a deprecation. The same version also added `chatAdvancedFileAnalysisEnabled` and `inferenceSessionLifetimeSec`, which it listed as new keys and did not deprecate.